**Comparison: which objects have describe, find and upsert tools in the Adobe Customer Journey Analytics plugin**

The Adobe Customer Journey Analytics plugin for Claude has seven `describe_` tools, eight `find_` tools and four `upsert_` tools. Sorting those 19 names by the object that each one mentions shows where the groups overlap.

| Object in the name | describe tool | find tool | upsert tool |
|---|---|---|---|
| Segment | `describe_Segment` | `find_Segments` | `upsert_Segment` |
| Calculated metric | `describe_Calculated_Metric` | `find_CalculatedMetrics` | `upsert_CalculatedMetric` |
| Audience | `describe_Audience` | `find_Audiences` | `upsert_Audience` |
| Project | `describe_Project` | `find_Projects` | `upsert_Project` |
| Dimension | `describe_Dimension` | `find_Dimensions` | none |
| Metric | `describe_Metric` | `find_Metrics` | none |
| Data view | none | `find_DataViews` | none |
| Date range | none | `find_DateRanges` | none |
| Cja | `describe_Cja` | none | none |

Four objects appear in all three groups: segments, calculated metrics, audiences and projects. Dimensions and metrics have describe and find tools but no upsert tool. Data views and date ranges are named only in the find group, while `describe_Cja` has no counterpart in either of the other two.

Spelling differs across the calculated metric row. The describe tool separates the words with an underscore (`describe_Calculated_Metric`), whereas `find_CalculatedMetrics` and `upsert_CalculatedMetric` join them.

The plugin's Claude marketplace listing says that users can pull metric data, create and manage segments and calculated metrics, and get instant answers directly in the conversation. Segments and calculated metrics, the two objects that the listing names as things to create and manage, both have a tool in each column of the table.